A cost-cleanup script at a fleet-management company adds an expiry rule to every S3 bucket in the account. One of them is the bucket that holds data for its Claude-based dispatch assistant.

That bucket was created by the Enterprise Frontier Safeguards (EFS) CloudFormation template, and it needs to be excluded from the script. A bucket that gains an expiry rule, or loses one of the required lifecycle rules, fails **Test setup** in the Claude Console or a later check. The template's rules, such as `anthropic-efs-transcripts-expiry` and `anthropic-expire-delete-markers`, stay as written.

The restriction covers more than lifecycle rules. Once the stack is deployed, the bucket configuration, bucket policy, KMS key policy, IAM roles and role policies are not to be edited. The single exception is setting `ReviewExpiryDays`, the number of days review files are kept, by adding it to `--parameter-overrides` in the deploy command.